**Add key**, **Verify** and the workspace's **Encryption key** setting are three distinct stages of setting up a customer-managed encryption key (CMEK) on Claude Platform. **Add key** puts an AWS KMS key into the **Encryption keys** list in the Claude Console. **Verify** checks that listed key. The **Encryption key** setting then attaches it to a chosen workspace. The irreversible stage is the last one: after attachment, the key can't be removed from the workspace or replaced.